**Q: I've built a few integrations on Claude Platform, and I assumed XML-structured prompts needed some special mechanism to attach the tags. How do they get into the prompt?**

You type them in. XML tags in a Claude prompt are plain text, so they go directly into the prompt string in your app's code, alongside the rest of the wording. A tag is simply a label in angle brackets, with an opening version before a part of the prompt and a closing version, marked by a slash, after it.

In Python, it can look like this:

```python
prompt = f"""<new_policy>
{new_policy}
</new_policy>"""
```

Here `<new_policy>` and `</new_policy>` are ordinary characters in the string, and Claude reads them as part of the prompt to see where that policy starts and ends.